Sofia, a freelance developer, finished a job for one client two weeks ago and now starts with another, on the same laptop and user account. Both clients manage Claude Code from the Enterprise Admin Console, and the new client's status line doesn't appear for her.

A computer applies the console's `hooks` and `statusLine`, the settings that run commands on the developer's computer in Claude Code 2.1.336 or later, only if it accepts that organization's commands. A computer with no managed settings accepts them, with one exception: another organization's commands ran in the developer's user account in the last 30 days.

Sofia's laptop has no managed settings, but her previous client's commands ran in her account within that window. The laptop therefore doesn't accept the new client's commands, and neither setting applies.